**The `container` parameter in the Claude Messages API**

`container` is a top-level request parameter that makes the code execution tool run in an existing sandboxed container. Its value is the ID from an earlier response, `response1.container.id` in the Python SDK. Files written earlier stay readable, although the second call sends only the new user message.

```python
client = anthropic.Anthropic()

response1 = client.messages.create(
    model="claude-opus-5-6",
    max_tokens=4096,
    messages=[{"role": "user", "content": "Write a file with a random number and save it to '/tmp/number.txt'"}],
    tools=[{"type": "code_execution_20250825", "name": "code_execution"}],
)

response2 = client.messages.create(
    container=response1.container.id,
    model="claude-opus-5-6",
    max_tokens=4096,
    messages=[{"role": "user", "content": "Read the number from '/tmp/number.txt' and calculate its square"}],
    tools=[{"type": "code_execution_20250825", "name": "code_execution"}],
)
```